An accountant named Leila needs help with a month-end checklist before a deadline. She asks in the shared finance channel in Slack, and Claude answers only "This channel is shared among several Claude workspaces, so Claude cannot respond here." She starts writing a ticket asking IT to change a setting.

She can get moving without the ticket. The fix for this Claude Tag refusal is to move the conversation to a channel that belongs to a single workspace, or to a DM with Claude. The finance channel spans several workspaces in her company's Enterprise Grid, and Claude declines when those workspaces are paired to different Claude organizations or it can't confirm they share one. The guest policy and scope settings don't override a refusal caused by different organizations.